At startup, a greeting-card verse generator fetches one Microsoft Entra token and keeps the string, with no timeout and no error check. For Workload Identity Federation with the Anthropic Python SDK, a function is the right shape, because the SDK calls it again on each refresh of the Claude API access token.

```python
import os
import requests

AUDIENCE = "api://<APP_ID>"

def fetch_entra_token() -> str:
    if endpoint := os.environ.get("IDENTITY_ENDPOINT"):
        response = requests.get(
            endpoint,
            headers={"X-IDENTITY-HEADER": os.environ["IDENTITY_HEADER"]},
            params={"api-version": "2019-08-01", "resource": AUDIENCE},
            timeout=5,
        )
    else:
        response = requests.get(
            "http://169.254.169.254/metadata/identity/oauth2/token",
            headers={"Metadata": "true"},
            params={"api-version": "2018-02-01", "resource": AUDIENCE},
            timeout=5,
        )
    response.raise_for_status()
    return response.json()["access_token"]
```

The first branch serves managed identities on App Service, Functions and Container Apps. The fallback is Azure Instance Metadata Service (IMDS) on VMs and VM Scale Sets. `<APP_ID>` is the Claude API audience app registration's client ID. Hand over the function uncalled: `WorkloadIdentityCredentials(identity_token_provider=fetch_entra_token, ...)`.